Anthropic's November 10, 2025 article "Best practices for prompt engineering for 2026" showed prefilling, or starting the AI's response for it, through the API. The messages list ended with an assistant message holding only an opening brace:

```
messages=[
    {"role": "user", "content": "Extract the name and price from this product description into JSON."},
    {"role": "assistant", "content": "{"}
]
```

The article said the AI would continue from that brace and output only valid JSON. For chat interfaces, it said the effect could be approximated with a very explicit instruction: "Output only valid JSON with no preamble. Begin your response with an opening brace."